Greptile, an AI code review company, achieved prompt cache hit rates close to 90% after shifting to the Claude Agent SDK, according to Anthropic's case study. The hit rate measures how often previously cached prompt content is reused. The gain cut costs for Greptile and also for its self-hosting customers. Those who self-host Greptile using their own Anthropic instances can roll out AI code review at larger scale without proportional cost increases.